Sentence-by-sentence streaming is how the Claude Cookbook notebook "Low latency voice assistant with ElevenLabs" joins Claude's streamed output to text-to-speech (TTS). Text from `stream.text_stream`, on a stream opened with `messages.stream` in the Anthropic Python SDK, collects in a buffer. A regular expression finds sentence-ending punctuation, and each complete sentence goes to ElevenLabs TTS at once.

```python
sentence_pattern = re.compile(r"[.!?]+")
sentence_buffer = ""
for text in stream.text_stream:
    sentence_buffer += text
    if sentence_pattern.search(sentence_buffer):
        sentences = sentence_pattern.split(sentence_buffer)
```

The method has a quality cost: every sentence is synthesized independently, without context, so the audio sounds disconnected and unnatural.